Dele has finished a weather server for the Model Context Protocol (MCP) and is looking for an upload button on the MCP Registry so he can send it his code. He won't need one, because the MCP Registry does not hold code.

Package registries such as npm, PyPI and Docker Hub host the packages, meaning the code and binaries. The MCP Registry, currently in preview, hosts metadata that points to those packages. The two work together. Dele could host a `weather-mcp` package on npm, and metadata in the MCP Registry could then map the "weather v1.2.0" server to `npm:weather-mcp`. Someone who discovers the server through its metadata learns which package it is, while the package itself stays on npm.